# Recovering a Slack thread with a stuck Claude Tag session

To get answers again when a thread's Claude Tag session is stuck, you can open a new thread and repeat the request, or replace the session in place. Replacing it archives the old session, and the new one rereads the thread and responds to the next message. Hold off while you can, because a quiet session might still be busy with a long task, and unfinished work is abandoned and can't be resumed. The last-resort command for this is:

```
@Claude !restart
```